**Q: I manage several LinkedIn accounts and want Claude to sort incoming comments and tags, then respond. Will the Ordinal connector do that on any workspace?**

It can do the work, but not necessarily on every workspace. The Ordinal connector lets Claude triage LinkedIn comments and @mentions, and reply or react from connected accounts. The condition is that LinkedIn comment and mention monitoring is available only on Ordinal workspaces where it's enabled, so a workspace without it enabled doesn't offer that monitoring. Related tools in the connector's list are `ordinal_list_linkedin_monitoring_comments`, `ordinal_list_linkedin_monitoring_mentions`, `ordinal_list_linkedin_monitoring_posts` and `ordinal_get_linkedin_mention`.